**My call to `client.messages.batches.create()` returned instantly, but there are no Claude replies in it. Did something break?**

Nothing broke. In the Anthropic Python SDK, `client.messages.batches.create()` submits a Message Batch (many requests sent together) and returns immediately, before Claude has answered any of them. Claude works through the requests later.

Progress is tracked by the batch's `processing_status`. Its value begins as `in_progress` and switches to `ended` once every request in the batch has finished. To see the current value, call `client.messages.batches.retrieve()` with the batch's ID. After the status reads `ended`, fetch the replies with `client.messages.batches.results()`. Most batches end within an hour, though one can take up to 24 hours.